A marketing coordinator was told that IT had added a brand-voice skill, but he can't find it in Claude's pane in Word. He wants to know whether it failed before he files a ticket.

His company deploys Claude for M365 through a third-party platform, where a bootstrap endpoint supplies admin-provisioned skills in a `skills` array. He can check from the pane itself. He selects the + button at the bottom of the chat pane and then selects Skills. A note at the top of the list names up to three skills that failed to load and gives the number of any others.

The note omits a failed skill when the pane still has a copy from an earlier load. A failure also doesn't free a place: the add-in keeps the first 200 skill names and does not substitute a later skill for one that failed.